# Timeline: from launch to a cancelled request in an MCP SDK v2 server

This sequence traces the example server that the mcp-builder skill, in Anthropic's anthropics/skills repository, provides for version 2 of the MCP TypeScript SDK.

**Process start.** The module reads `process.env.EXAMPLE_API_KEY`. With no key, it writes a message through `console.error` and ends with `process.exit(1)`, before any transport is started.

**Module setup.** The upstream API client, a function called `apiRequest`, is defined at module scope. Every server instance created later uses this same client.

**Transport choice.** When `TRANSPORT` equals `http`, the file prepares three pieces: `createMcpHandler(createServer)`, `createMcpExpressApp()`, which brings `express.json()` and Host/Origin checks for localhost, and `toNodeHandler(handler)`. It mounts them on one route:

```typescript
app.all("/mcp", (req, res) => void nodeHandler(req, res, req.body));
```

The app then listens on 127.0.0.1, using `PORT` if set and 3000 if not. With any other `TRANSPORT` value, or none, the file calls `serveStdio(createServer)` and logs its startup line with `console.error`.

**A client arrives.** Now `createServer` runs. This factory function builds an `McpServer` and registers the tools. Over stdio it is invoked per connection; over HTTP it is invoked per request.

**A tool is called.** The handler forwards `ctx.mcpReq.signal` to `apiRequest`, which sends the key upstream as a bearer token in the `Authorization` header and gives `fetch` a merged signal:

```typescript
signal: AbortSignal.any([signal, AbortSignal.timeout(30_000)])
```

**The request ends early.** Either of two events aborts the upstream fetch: the client cancels the tool call, or 30 seconds elapse.